Some identity providers accept an OAuth redirect only when its port exactly matches the one they expect, whereas Entra takes whichever port is used. An administrator configuring an MCP server in Claude Desktop on 3P needs to pin the port only for a provider of the first kind and should otherwise leave it alone. The port is given as an integer in the server's `managedMcpServers` entry, under the name `oauth.callbackPort`.